A risk officer hears that the quant desk plans to let AI agents try out large numbers of trading ideas. His worry is familiar: test enough ideas and some will look good by chance, especially if whoever builds them has seen the data used to grade them.

The agent-run research loop in Anthropic's guide "The AI Investment Firm" includes two safeguards at the scoring step. When the evaluator agent scores each signal against the firm's criteria, it uses multiple-testing controls, which account for how many tests have been run. It also uses a holdout set, data kept aside that the agents can't access. The planner agent proposes hypotheses and researcher agents write and test signal code in isolated copies of the codebase, and human researchers then review the scored signals and decide which to pursue.